**I measure my files in characters, not tokens. How much text fits in Claude Sonnet 5.5, and can scanned pages go in as pictures?**

Claude Sonnet 5.5 has a 1M-token context window. On the current tokenizer, introduced with Claude Opus 4.7, that is roughly 2.5M Unicode characters, or about 555k words. Treat these as approximations and leave some margin.

Be careful with older estimates. Models before that tokenizer fit about 750k words in 1M tokens, so a sizing rule built on them overstates what Claude Sonnet 5.5 can hold.

Scanned pages can go in as images, since Claude Sonnet 5.5 accepts both text and images as input. Its output is text.